**What do I send back from a turn with two `fallback` blocks in it?**

*I'm wary, because dropping blocks from history usually sounds dangerous for thinking on the Claude API.*

Find the final `fallback` block in that turn. From the content before it, leave out these block types:

- `thinking`
- `redacted_thinking`
- client-side `tool_use`
- unpaired `server_tool_use`

Do this from the first time you send the turn back, and keep the `fallback` block where it appeared. This omission is compatible with preserved thinking, the check that verifies replayed thinking blocks against the conversation before them, so it should not be flagged as a harmful edit. The Refusals and fallback page asks for it under "Continuing the conversation" and carries the full list of blocks to leave out.